Through Workload Identity Federation, the back end of a Linked billing app (beta, Claude API) establishes its identity using short-lived tokens. Those tokens come from an identity provider that the developer already controls. The choice is not limited to the identity providers Anthropic lists: a developer whose provider is missing from that list can register any OpenID Connect provider as a federation issuer.